The chess coach who co-founded a tournament pairing app has strong opinions on how the standings screen should look and writes no code. Her partner, the developer, has started building a small internal page where she could type requests, see Claude's mockups and ask for changes.

Anthropic already has a product for this work. Claude Design is the option for frontend design outside the Claude API. It provides a canvas and design tools, and Claude generates designs there and iterates on them interactively. The coach can work on the standings screen in Claude Design, starting from https://support.claude.com/en/articles/14604416-get-started-with-claude-design.

For front ends that the app's own code requests through the Claude API, the tool is different: Anthropic's sample `<frontend_aesthetics>` snippet, a block of design guidance added to the system prompt.